Noor runs operations at a retailer subject to California's privacy law. She is launching a sign-up form and hiring an outside company to handle the information it gathers. She has two questions: when must customers be told what is collected, and what must the vendor contract say?

The `compliance-check` skill in Anthropic's Legal Productivity Plugin (anthropics/knowledge-work-plugins) covers both in its summary of the CCPA/CPRA (California Consumer Privacy Act / California Privacy Rights Act). A privacy notice must be provided at or before collection, describing the categories of personal information collected and the purposes. Contracts with service providers must restrict use of personal information to the specified business purpose.

For Noor, the notice has to reach customers no later than the moment the form collects their details, and the contract has to confine the vendor to the stated purpose. The skill is not legal advice and recommends qualified legal review.